Six months after launch, a developer at a coffee importer is asked for a runbook covering the link between claude.ai and the private bean-grading server. The first heading is "things that run out", and she needs to fill it.

The link is an MCP tunnel in Claude Enterprise, which makes a private Model Context Protocol (MCP) server usable as a custom connector. Four items make up its tunnel credentials: the connect token, the setup token, the certificate authority (CA), and the proxy's server certificate that the CA signs.

Renewal of the server certificate is done by `setup`, the setup component of the tunnel stack, on its scheduled runs. The runbook notes that renewal depends on those runs. Operators should still plan for expiry, so she also records the expiry dates of the tunnel's tokens and certificates and assigns someone to track them.